# Rollout checklist: SSH sessions in Claude Desktop's Code tab

An SSH session runs Claude Code on a remote host, so the rollout touches two machines.

**On each user's computer**

- [ ] Set `sshHostAllowlist`, the managed list of permitted SSH hosts, to the same list as in server-managed settings. Desktop doesn't get your server-managed list when a user signs in to a personal account or another organization. Claude Desktop v3.1623.0 or later reads the key from both places.
- [ ] If you decide against SSH sessions altogether, set an empty array in every managed source. No host matches an empty array, while leaving the key unset imposes no restriction.

**On each remote host**

- [ ] Install shared skills as enterprise skills, which are installed once per machine for all of its users. They belong where the session runs: the remote host for SSH sessions, and the user's computer for local sessions.
- [ ] Use the path for that machine's platform:
  - Linux: `/etc/claude-code/.claude/skills/<skill-name>/SKILL.md`
  - macOS: `/Library/Application Support/ClaudeCode/.claude/skills/<skill-name>/SKILL.md`
  - Windows: `C:\Program Files\ClaudeCode\.claude\skills\<skill-name>\SKILL.md`

**Verify the skills**

- [ ] Install a test skill with nothing but `name` and `description` in its frontmatter.
- [ ] Start a new session on the host and send a message first.
- [ ] Type `/` and the opening letters of the skill's name in the prompt box, and look for the skill in the list.